**Desktop extension keys and plugin-bundled files in Claude Desktop on 3P**

`isDesktopExtensionEnabled` and `isDesktopExtensionSignatureRequired` can each keep Claude Desktop on third-party (3P), version 20.10192.0 or later, from starting servers that plugins bundle as `.mcpb` or `.dxt` files, including in the organization's own plugins. The first must be set explicitly to `false`, since an unset key doesn't stop plugins' files. The second works when set to `true`, and it stops signed files in plugins too. Versions before 20.10192.0 aren't covered by either key for this purpose, so those devices need `isLocalDevMcpEnabled` or `allowedPluginMcpServers`.